**`BetaGoogleManagedProjectCMEKControl`**

`BetaGoogleManagedProjectCMEKControl` is the customer-managed encryption key (CMEK) control in the Claude API's beta Data Controls API for Google-managed projects. It is either disabled or enabled:

```
BetaGoogleManagedProjectCMEKControl = BetaGoogleManagedProjectCMEKDisabled or BetaGoogleManagedProjectCMEKEnabled
```

The control is the key in the customer's Google Cloud KMS that is set for each region. It covers the project's requests that name no user profile, and those that name a user profile with no key of its own for the project.